Parking bays in a garage app are labeled with a level letter and up to three digits, like `C117`. The regex inherited from the app's search code wraps the label in `\b` markers, and the developer wants to reuse it for Claude's answers.

In structured outputs on the Claude API (schema-guided JSON), `pattern` handles a subset of regex. It supports full matching with `^...$` or partial matching, groups `(...)`, the classes `[]`, `.`, `\d`, `\w` and `\s`, and the quantifiers `*`, `+`, `?` and simple `{n,m}`. It lacks word boundaries (`\b`, `\B`), backreferences (`\1`), lookahead and lookbehind (`(?=...)`, `(?!...)`), and complex `{n,m}` quantifiers with large ranges. Anchors can replace the boundaries here:

```json
{ "type": "string", "pattern": "^[A-F]\\d{1,3}$" }
```

Simple patterns work well, while complex ones might cause 400 errors. Claude 5.5 and earlier models differ in some rules.